Before reading a user ID from a cost row, Python code should confirm two things: that the row has an actor, and that the actor is a user. Rows that fail either test are skipped, and the rest supply `actor.user_id` and `cost_row.cost.amount`. The example totals spend per Claude Enterprise member from Usage and Cost Analytics API rows grouped by actor, using the check `if actor is not None and actor.type == "user_actor":` on the value of `cost_row.group.actor`.

```python
from collections import defaultdict
from decimal import Decimal

import anthropic

client = anthropic.Anthropic()

cost_rows = client.beta.organization.analytics.cost.list(
    starting_at="2026-06-09T00:00:00Z",
    ending_at="2026-06-23T00:00:00Z",
    time_bucket_width="1d",
    actor_types=["user_actor"],
    group_by=["actor"],
    limit=1000,
)

totals = defaultdict(Decimal)
for cost_row in cost_rows:
    actor = cost_row.group.actor
    if actor is not None and actor.type == "user_actor":
        totals[actor.user_id] += Decimal(cost_row.cost.amount)
```